**`device_authorization_endpoint` in Claude Desktop's device-code bootstrap mode**

`device_authorization_endpoint` starts the device-code grant when a Claude Desktop bootstrap server acts as its own authorization server. A `POST` to it returns:

```json
{
  "device_code": "EXAMPLE-DEVICE-CODE-OPAQUE-TO-CLIENT",
  "user_code": "ABCD-EFGH",
  "verification_uri": "https://YOUR_BOOTSTRAP_HOST/activate",
  "verification_uri_complete": "https://YOUR_BOOTSTRAP_HOST/activate?user_code=ABCD-EFGH",
  "interval": 5,
  "expires_in": 600
}
```

The app opens the verification URL in the user's browser and displays the user code. Both `verification_uri` and `verification_uri_complete` must be on the `bootstrapUrl` origin, so federate behind your own pages instead of returning an upstream provider's URL directly.